The backend of a knitting-pattern marketplace routes all its file listings through one wrapper, which always attaches a page size and then follows the cursor. Now the developer wants that wrapper to look up a dozen specific pattern PDFs by ID. On the Claude Files API list endpoint, that lookup uses `ids[]` query parameters, and it follows different rules from a paged list.

A request with `ids[]` cannot also include `limit`, the page size, or `page`, the parameter that receives a cursor. The wrapper must drop both. It has no cursor to follow either, because the response is always a single page whose `next_page` is `null`.

A separate code path is the clean fix: send up to 100 IDs, read `data` once, and compare returned IDs with requested ones, since an ID that doesn't resolve to a file in the workspace is omitted without an error.